Code whose only job is to produce a result does not have to be read before it is used. In an Agent Skill on Claude Platform, a reference in an instruction file is enough: the Skill's `forms.md` can mention `extract_fields.py`, and Claude runs the program without loading its contents into context, the space shared with the system prompt and conversation history. Authors choose this route most often, and its greater reliability and efficiency make it the better fit for most utility scripts. The treatment is called running, or executing, the script.